**Certified queries and Live sharing settings in Claude Data**

Certified queries and Live sharing are beta features of Claude Data, and each has its own organization setting. The two settings appear under Data in Templates, at Organization settings > Artifacts, and they are hidden when the Data template is off. Both are on by default on Team plans and off by default on Enterprise plans.